`ANTHROPIC_AWS_WORKSPACE_ID` is the environment variable that gives a workspace ID to `Anthropic::AWSClient`, the Anthropic Ruby SDK's class for Claude Platform on AWS. The alternative is the constructor's `workspace_id:` argument. This support is in beta. The class is included in the main `anthropic` gem, and it requires the `aws-sdk-core` gem.

```ruby
client = Anthropic::AWSClient.new(workspace_id: "your-workspace-id")
```